The Color Codes Reference in the applying-brand-guidelines skill's REFERENCE.md, part of Anthropic's claude-cookbooks repository, splits the sample Acme Corporation palette into a digital table and a print table. Each digital color has a hex code, RGB values and a usage: Acme Blue (#0066CC; 0, 102, 204) is for primary headers and CTAs, and others cover body text, positive values, warnings, errors, muted text and backgrounds. Each print color has CMYK values and a Pantone match, so Acme Blue appears there as 100, 50, 0, 20 and 2935 C.